**Worked example: a React video grid growing from three to five cameras**

The Zoom plugin for Claude (partner-built, in Anthropic's knowledge-work-plugins repository) has a video-rendering guide for the Zoom Video SDK for Web that splits a gallery into two React components. `VideoGrid` tracks who has video on, and `VideoTile` displays one user.

Suppose three participants have cameras on when `VideoGrid` mounts. Its effect seeds the list with them and subscribes to changes:

```typescript
setParticipants(client.getAllUser().filter(p => p.bVideoOn));
client.on('peer-video-state-change', handleVideoChange);

return () => {
  client.off('peer-video-state-change', handleVideoChange);
};
```

With three entries, every tile gets `VideoQuality.Video_360P`, the level used for four or fewer participants.

Each `VideoTile` receives `userId`, `stream` and an optional `quality`, which defaults to `VideoQuality.Video_360P`. Its `useEffect` awaits the element and checks a `mounted` flag before touching the container ref:

```typescript
const element = await stream.attachVideo(userId, quality);
if (mounted && containerRef.current) {
  containerRef.current.innerHTML = '';
  containerRef.current.appendChild(element);
  setIsAttached(true);
}
```

A fourth person starts video. The handler sees the action `'Start'`, looks the user up with `client.getUser(payload.userId)`, and adds them provided they are not already listed. Four participants still render at 360P.

When a fifth camera comes on, the count exceeds four and the grid passes `VideoQuality.Video_180P` to the tiles. Because `quality` is among the tile effect's dependencies, the cleanup runs: it sets `mounted` to false and calls `stream.detachVideo(userId)` if the video was attached. The effect then attaches at the new level.

Any action other than `'Start'` removes that user from the list, so one camera turning off returns the grid to four tiles at 360P.